**Rendering and removing other participants' video in a Zoom Video SDK web app**

Showing a remote participant's video in the Zoom Video SDK for Web takes two steps: await `stream.attachVideo`, which returns an element, then append that element to the page. Taking it down means awaiting `stream.detachVideo(userId)` and clearing the container's contents. The app learns which to do from an `action` of `'Start'` or `'Stop'`, delivered with the `userId` by `peer-video-state-change`, an event that the Zoom plugin's event-handling guide flags as critical.

```javascript
// action === 'Start'
const element = await stream.attachVideo(userId, VideoQuality.Video_360P);
document.getElementById(`video-${userId}`)?.appendChild(element);

// action === 'Stop'
await stream.detachVideo(userId);
const container = document.getElementById(`video-${userId}`);
if (container) container.innerHTML = '';
```